A failed agent turn is easier to investigate when its model requests and tool uses show up as spans, the individual steps of a trace. For a developer on Claude Platform on AWS, such traces are available for Managed Agents sessions, and ordinary Messages API requests can be traced there too. Neither depends on which Claude model is in use. Both come from OpenTelemetry tracing, available on Claude Platform on AWS for the Messages API and Managed Agents on all models.